**We're an agency with a number of client accounts in Campaign Monitor. Do I have to ask Claude about each client separately?**

You don't. Agencies using the Campaign Monitor plugin for Claude can ask across every client account they manage in one question. Rather than repeating a performance question account by account, you put it once, in plain language, and it spans your clients. The reach of that question follows your own access: the connector only sees what you can already see in Campaign Monitor, so it does not open up accounts that you couldn't view yourself.